Debugging a Zoom Meeting SDK Web integration on mobile is handled with vConsole in the Zoom plugin's common-issues guide (anthropics/knowledge-work-plugins), which instantiates it only after a user-agent check for iPhone, iPad, iPod or Android. To get the SDK's own logging, both views take the same option at initialization: Component View through `client.init()` and Client View through `ZoomMtg.init()`, which writes to the console. That option is `debug: true`.

```javascript
if (/iPhone|iPad|iPod|Android/i.test(navigator.userAgent)) {
  const vConsole = new VConsole();
}
```